While a multi-minute test suite is executing, Claude can still get complete answers from tools that return in seconds. Without async tools on the Claude Messages API, none of a turn's results would reach Claude before the slowest call returned. Anthropic's example Python loop avoids that by splitting its tools in two. The fast kind is answered with a final result on the spot. The slow kind is launched and acknowledged straight away through a `tool_result` with `status: "running"`. In that program, the slow tool is named `run_tests`.